**Braces and parentheses in `sandbox.filesystem` paths**

Claude Code treats braces and parentheses in `sandbox.filesystem` paths as ordinary characters. The entry `~/data/{keys,tokens}` therefore covers a single directory whose name is `{keys,tokens}`, and it doesn't expand into two alternatives. When the goal is to cover both `~/data/keys` and `~/data/tokens`, each one needs its own entry in the list:

```json
{
  "sandbox": {
    "filesystem": {
      "denyRead": ["~/data/keys", "~/data/tokens"]
    }
  }
}
```